A newly made animation in Claude begins as private to its creator, so colleagues don't see it automatically. Letting others in is a deliberate step: open the animation, then use the "Share" button. This private starting state applies to animations from Claude Motion, the beta feature on Team and Enterprise plans that builds short animations from a user's content.